**I'm new to this plugin. Does fill-form sign the document too, or is that separate?**

It is usually separate. The `/pdf-viewer:fill-form` command in Anthropic's PDF Viewer plugin notes that signature fields tend to be distinct from text fields. It tells Claude to fill the text first and then hand off to `/pdf-viewer:sign`, the command that places a signature or initials image on the page. The command's W-9 example ends this way, with Claude saying: "Here's the filled form [screenshot]. The signature line is still blank — want to add your signature with `/pdf-viewer:sign`?"